**Q: My user's screen share ended and they swear they never clicked anything. How can my Zoom Video SDK web app detect that kind of thing?**

Handle `passively-stop-share`. In the Zoom Video SDK for Web, this event fires when the local user is forced to stop screen sharing. The payload is itself the reason, a value of type `PassiveStopShareReason`. The events reference in the partner-built Zoom plugin for Claude names two reasons, `'PrivilegeChange'` and `'AnotherShareStarted'`, and follows them with "etc.", so those two are examples rather than a complete list and a handler should allow for other values.

```typescript
client.on('passively-stop-share', (payload: PassiveStopShareReason) => {});

// Reasons: 'PrivilegeChange', 'AnotherShareStarted', etc.
```